If you want to restrict the filesystem and network access of the shell commands Claude runs in Claude Code, the product ships with a mechanism for that. Commands issued through the Bash tool, the PowerShell tool, and the Monitor tool can be confined using primitives that the operating system provides. This built-in mechanism is called the sandboxed Bash tool. One platform is excluded: it does not work on native Windows, so Windows users should turn to WSL2, a container, or a VM.